**From raw token to authenticated session in three steps (Managed Agents, Ruby)**

An agent in Claude Managed Agents (beta) declares its MCP servers without auth, so the credentials reach a session by another route. First there must be somewhere to keep them, which is a vault, made in Ruby with `client.beta.vaults.create`. Next the credential is placed in that vault by calling `client.beta.vaults.credentials.create(vault.id, ...)`. Finally the session is told which vaults to use: `client.beta.sessions.create` gets `vault_ids: [vault.id]`. The vault's ID from step one is an input to both later steps, so creating the vault comes first.